"Signature move" is a term from Anthropic's AI Fluency Index, the research on how people get better at working with Claude. It names the gateway behavior that, when present, lifts the other fluency indicators most reliably. Fluency has a shared structure across Chat, Claude Code and Claude Cowork, yet every product has its own entry point. For that reason, onboarding for a given Claude product should teach that product's signature move first.